Model support for workload authorization grants, the beta feature (by request) that gives agents in Claude Managed Agents OAuth access tokens under their own identity, includes `claude-fable-5-2`, `claude-mythos-5-2`, `claude-mythos-preview`, `claude-opus-5-6`, `claude-sonnet-5-6`, `claude-haiku-5-5` and `claude-haiku-4-5-20251001`. Claude 4 models such as `claude-opus-4-8`, `claude-sonnet-4-6` and `claude-opus-4-5-20251101` are on the supported list as well. The supported platform is the Claude API.